The `order_by` parameter of `GET /v1/compliance/apps/sessions/remote`, which lists cloud-run sessions in the Claude Compliance API, is validated together with the request's filters. A 400 `invalid_request_error` results in three cases:

- The request has a filter that its `order_by` value does not allow.
- It sets `order_by=updated_at` but sends neither `updated_at.gte` nor `updated_at.gt`.
- Under `order_by=updated_at`, its first-page bound lies more than 30 days in the past.

Correct the request before sending it again. Older sessions are read in the default order, `order_by=created_at`.